Use `model_id_overrides` to add a model that is newer than the release of your self-hosted Claude Managed Agents server when `inference.provider` is `vertex` or `foundry`. The value `vertex` sends model calls to Claude Models on Google Cloud (Google managed), and `foundry` sends them to Microsoft Foundry. Both providers use the same setting for this job. Once the model is added, restart your servers.